A test suite for a job-board scraper includes a branch for the case where Claude reports that it couldn't keep its reply within the required JSON shape. The coverage report shows that the branch never runs against Claude Sonnet 5.5, and the developer suspects a bug in her handler.

The handler isn't the cause. Her scraper uses structured outputs on the Claude API, which constrain output to a JSON schema, and the branch checks whether `stop_reason` equals `schema_enforcement_failed`. Claude Mythos Preview and all models with a version number of 5.5 or lower don't return that stop reason.

She also shouldn't read its absence as proof of a perfect match. On Claude Sonnet 5.5, an `enum` value can come back with capitalization that differs from the schema, and such a response completes normally with no error and no special `stop_reason`. Her own code has to handle that case.